# Workspace lists on Claude API telemetry destinations

A telemetry destination in the Claude API is a place where spans from an organization's workspaces are sent. Which workspaces a destination covers can be set by a workspace list attached to it. The Add a Telemetry Destination Workspace endpoint puts one workspace on that list per request:

```
POST /v1/organizations/telemetry_destinations/{destination_id}/workspaces/{workspace_id}
```

Putting a workspace on the list does not always turn export on for it. The result depends on whether the list works under `include` or under `exclude`. With `include`, the spans of the added workspace begin flowing to the destination. With `exclude`, the same request has the opposite effect, and the workspace's spans stop arriving there.

Each entry on the list is represented by a `TelemetryDestinationWorkspace` object, and its meaning follows the same split. An entry under `include` says that the destination covers this workspace. An entry under `exclude` says that the destination covers every workspace other than this one. The object therefore has to be read together with the list's mode to know whether the workspace is covered.

Two limits apply to the list itself. It can contain no more than 1,000 workspaces. It also does not exist on every destination: when a destination's `workspaces.type` is `all`, there is no list to add to, and the endpoint responds with status 400. The coverage of such a destination is changed by updating the destination's `workspaces`.